A provisioning pipeline cannot set up or tear down plugin marketplaces by API: claude.ai is where a Claude Enterprise organization creates them, connects them to a repository and deletes them. Once a marketplace exists, automation can list it, look it up and, if the organization owns it, set the default installation setting for its plugins. Those operations live under `/v1/organizations/plugin_marketplaces` in the Plugins API.